**We're on Enterprise Grid. I take it `!fork` is limited to channels in my own workspace?**

It can reach further than that. On Slack Enterprise Grid, the `!fork` command in Claude Tag (Claude in Slack) can continue a thread in a public channel that belongs to another workspace of your grid, provided that workspace is paired to the same Claude organization. The exception is a channel shared across workspaces, which doesn't work as a destination.

The usual destination rules still apply. You and Claude both need to be members of the channel, and you select it from Slack's `#` autocomplete so it arrives as a channel mention:

```text
@Claude !fork #channel <prompt>
```

The thread you fork from must be in a public channel.